The setup component of an MCP tunnel on Claude Platform (research preview) runs as a Helm Job or as the Compose `setup` service. It authenticates to the Tunnels API by exchanging an OIDC JWT through your federation rule. A failed exchange has the same failure modes as in Workload Identity Federation: subject, audience, issuer, JWKS and lifetime. That reference's "Troubleshoot a failed exchange" guidance applies.